`dmPolicy` is a top-level key in `access.json`, the config file of the iMessage channel plugin for Claude Code. It sets how the plugin handles texts from senders who are not listed in `allowFrom`, the array of permitted addresses. Its default is `"allowlist"`, chosen because the plugin reads the user's personal `chat.db`, the macOS Messages database. Self-chat, where the user texts their own address, bypasses `dmPolicy` whatever its value.

```jsonc
"dmPolicy": "allowlist",
```